**Design note: preparing Ubuntu devices before an offline rollout of Claude Desktop on 3P**

This note records the decisions to settle before the offline `.deb` of Claude Desktop on third-party (3P) reaches any Linux device.

**Order of work.** Configuration goes out first, and the package follows. If the app must not contact Anthropic, the configuration also has to contain the keys that turn off connections to Anthropic.

**Route A: the in-app configuration window.** The administrator changes those settings inside the window and exports the file afterward. Exporting first and editing the file later is unreliable, because the app can ignore the settings in an exported file that was edited.

**Route B: `/etc/claude-desktop/managed-settings.json`.** The keys that turn off connections to Anthropic must not be the only content of this file. When they stand there on their own, the app ignores the user's local configuration, including its inference provider, and tries to load claude.ai.

**Disk budget.** Reserve about 3 GB per device for the package. Each person who runs tasks adds a further requirement: the free space given in the Claude Desktop system requirements, available in that person's home folder.

**Mount options.** Programs must be allowed to run from `~/.config/Claude-3p`. Review how the file system that holds this folder is mounted. With `noexec`, which blocks programs from running there, sessions can't start. Support staff should know this symptom in advance, because the app then tells the user to reinstall Claude, and a reinstall leaves the problem in place.